To find out how Claude would respond to a request, a non-coding marketer at Anthropic began with a trivial test before attempting any real work tool. He received a back end, a simplistic front end and instructions for running the result. The test project was a calculator app made in Claude Code, and the marketer was Austin Lau of Anthropic's growth marketing team. According to Anthropic's January 2026 account, it shifted his view of what was possible in his job.